**Q: Got `"view_range": [16, -1]` from Claude's text editor tool. Negative line number. Bug?**

No, that value is valid. In the `view` command of Claude's text editor tool (`str_replace_based_edit_tool`), the optional `view_range` parameter is an array of two integers, the start line followed by the end line. An end line of -1 means read to the end of the file. Numbering is 1-indexed, so `[16, -1]` asks for the sixteenth line through the last one:

```json
{
  "command": "view",
  "path": "primes.py",
  "view_range": [16, -1]
}
```

Handle -1 explicitly in your code, and remember that the first line of the file is line 1. The range has meaning only when `path` points to a file; it doesn't apply when viewing a directory. Returning content with line numbers prepended is essential for Claude to use the range successfully.